**When replying about a bug, I believe /draft-response wants a promise of ongoing updates and not only a fix estimate. Have I got that right?**

You have. For an issue or bug, the `/draft-response` skill in Anthropic's customer-support plugin lists setting expectations for the resolution timeline and committing to updates at regular intervals as two separate points. They come last in a five-part approach. The reply first acknowledges the impact on the customer's work, then states what is known about the issue and its status. A workaround is provided if one is available. The timeline expectations and the commitment to regular updates complete the message.